**Q: I administer Claude Desktop on 3P. How do I stop people from adding their own hooks?**

Set `allowManagedHooksOnly` to `true` in the Claude Code managed settings on each device. Hooks run at set points in a session, for example to log each prompt or block a tool call, and this key stops the ones that users add.

```json
"allowManagedHooksOnly": true
```

SSH remote sessions need one more step. Claude Code on the host doesn't read the device's managed settings, so deploy the same managed settings file on the remote host as well. In managed settings, the key also stops the hooks of plugins that Claude Desktop delivers. If this is the device's first Claude Code managed settings file, include `"parentSettingsBehavior": "merge"`, or it can replace Claude Desktop's policy, including the sandbox.